Where an AI policy says nothing about a practice and also does not contradict it, the company can defend the practice as things stand, though revised wording would be cleaner. The revision matters particularly if external parties are affected or a reasonable expectation is created. Policy-monitor, a skill of the ai-governance-legal plugin in anthropics/claude-for-legal, classifies this kind of gap as an ADVISABLE update, as distinct from a REQUIRED one.